**Q: If my app doesn't care about names, will Claude's consent screen still ask people to hand theirs over?**

Only if you request it. In signing in with Claude, a Beta Service, the approval page shows your app's name and what the app is asking for. The baseline item is an identifier for the user's account. Email address and name appear on the page when your app requests them, so an app that skips the name doesn't have it listed.

After the user approves, their browser goes back to your server, and your app receives a signed ID token holding the approved details. The user's Claude credentials are never part of what you receive.